**Fresh Linux box. What do I need to install for srt?**

Anthropic Sandbox Runtime (`srt`) requires three packages on Linux. `bubblewrap` is the container runtime, `socat` is the socket relay used for proxy bridging, and `ripgrep` is the fast search tool used for deny path detection. On Ubuntu or Debian, install them with `apt-get install`:

```bash
apt-get install bubblewrap
apt-get install socat
apt-get install ripgrep
```

The package names are the same on the other listed distributions. On Fedora the command is `dnf install`, as in `dnf install socat`, and on Arch it is `pacman -S`, as in `pacman -S ripgrep`.